Two values for a Zoom Team Chat app are classed as runtime-only and kept apart from the standard `.env` keys such as `ZOOM_CLIENT_ID` and `ZOOM_CLIENT_SECRET`. This separation is made by the Zoom plugin's Team Chat environment variable reference, which belongs to the team-chat skill in Anthropic's knowledge-work-plugins repository. The two runtime-only names are `ZOOM_ACCESS_TOKEN` and `ZOOM_REFRESH_TOKEN`.